`inferenceVertexCredentialsFile`, the Claude Desktop on 3P (third-party) key that holds the full path to a GCP service-account JSON file for Vertex, also determines which file Code sessions over SSH use. When the key is set and the remote host runs Linux or macOS, the session uses the file at the same place under the user's home folder on that host. One exception applies: if the configured file is not inside the home folder on the local computer, those SSH sessions need a launcher.